# Code review: a shell profile for Claude Code opt-outs

A teammate who uses the Claude API directly proposed this addition to a shell profile:

```bash
# Turn off error reports and /feedback submissions
export DISABLE_TELEMETRY=1
```

**Comment 1: the variable does not match the stated goal.** Claude Code has two kinds of operational telemetry, each with its own switch. `DISABLE_TELEMETRY=1` covers usage metrics, and `DISABLE_ERROR_REPORTING=1` covers error reports.

**Comment 2: there is a side effect.** `DISABLE_TELEMETRY` also disables feature-flag evaluation, which can make Remote Control unavailable. `CLAUDE_CODE_DISABLE_NONESSENTIAL_TRAFFIC`, which shuts off all non-essential traffic at once, has the same effect. `DISABLE_ERROR_REPORTING` does not.

**Comment 3: know what an error report holds.** It consists of error messages and stack traces from Claude Code's own internals, delivered over TLS to a third-party error tracking service. Known patterns of secrets, file paths, email addresses, and other personal information are redacted before anything leaves the machine.

**Comment 4: `/feedback` has its own opt-out.** Running `/feedback` sends a copy of the conversation history, code included, to Anthropic, and `/bug` and `/share` use the same submission path. The opt-out is `DISABLE_FEEDBACK_COMMAND` set to `1`. Anyone who keeps the command can limit its scope in the feedback dialog, which defaults to the current session only and can be widened to other sessions from the same project over the last 24 hours or 7 days.

Suggested replacement:

```bash
# Turn off error reports and /feedback submissions
export DISABLE_ERROR_REPORTING=1
export DISABLE_FEEDBACK_COMMAND=1
```